**Code review: a Python update that resets a session's tool policy in Claude Managed Agents**

The change under review adds the Linear MCP server to an existing Managed Agents session. That session was running with an `auto` permission policy and with both web tools disabled.

```python
client.beta.sessions.update(
    session.id,
    agent={
        "tools": [
            {"type": "agent_toolset_20260401"},
            {"type": "mcp_toolset", "mcp_server_name": "linear"},
        ],
        "mcp_servers": [{"type": "url", "name": "linear", "url": "https://mcp.linear.app/sse"}],
    },
)
```

**The call shape is right.** `client.beta.sessions.update` takes the session ID and an `agent` dictionary with `tools` and `mcp_servers`, and the `mcp_toolset` entry is correctly matched to a server named `linear`.

**Blocking: the built-in toolset lost its settings.** Arrays sent to `sessions.update()` overwrite what was there. Because this entry has no `default_config` or `configs`, the permission policy falls back to `always_allow`, and web fetch and web search become available again. Restore the full entry:

```python
{
    "type": "agent_toolset_20260401",
    "default_config": {"permission_policy": {"type": "auto"}},
    "configs": [
        {"name": "web_fetch", "enabled": False},
        {"name": "web_search", "enabled": False},
    ],
}
```

Written this way, `auto` is the toolset's default policy, and the two `configs` items turn off `web_fetch` and `web_search`. Custom tools need equal care, since each one's `permission_policy` has to be carried into the new array.

**Suggestion: build the arrays from live state.** Hand-written lists drop anything the author forgot. Fetch the session with `GET`, add the new entries to what comes back, and `POST` the result.

**Note on scope.** The pull request description says the agent will have Linear from now on. It will not: this update is local to the session, produces no agent version, and never reaches the agent object.